**Claude Whiteboards Compared Across Plans**

When Anthropic announced general availability for Claude Whiteboards, the shared board where a team brainstorms with Claude, it said the feature was rolling out to six plans: Free, Pro, Max, Ultra, Team, and Enterprise. Three of those plans came with specific terms.

| Plan | Included in the rollout | Terms stated at general availability |
|---|---|---|
| Free | Yes | Boards can't be shared by link or invite |
| Pro | Yes | None stated |
| Max | Yes | None stated |
| Ultra | Yes | None stated |
| Team | Yes | On by default |
| Enterprise | Yes | Turns on by default on January 6 for eligible organizations that haven't chosen a setting |

The Free plan's term concerns sharing. Free was part of the Claude Whiteboards rollout, but a board on that plan can't be passed to others through a link or an invitation.

Team and Enterprise differ in their defaults. On Team plans the feature is simply on by default, with no date or condition attached in the announcement. For Enterprise plans, Anthropic set a date and two conditions: the default would take effect on January 6, it would apply to eligible organizations, and it would cover those that had not already chosen a setting.